**A different tool order, the same right result**

An eval's author expects a Claude agent to call one tool and then another. The agent calls them in reverse order and still arrives at a correct, well-grounded answer. A scoring function tied to the expected sequence marks this as a failure although the task was solved. Required wording and required intermediate steps cause the same false failures. Scoring should confirm correctness and appropriate grounding without dictating how the agent got there, a principle known as grading outcomes, not paths.